An image-size error on a Claude API request with several listed fallback models gives a target size that suits every one of them, since the check covers the whole `fallbacks` list in advance. When the refusal's category picks the model instead (default routing), a candidate that would resize the image is removed. Server-side fallback (beta) behaves this way for images marked with:

```json
{"oversized_image": "error"}
```